**Creating queued exchange accounts in one call**

All the exchange accounts a user has queued are sent to Tres Finance together, in one batch call where possible, as a list of `InternalAccountInput` values. Back come the accounts (`id`, `name`, `identifier`, `parentPlatform`, `status`) and validation results (`iaIdentifier`, with `issueType` and `errorMessage`). The tres-wallets-upload skill of the TRES Finance plugin for Claude Code does this through the TRES MCP mutation `updateBatchInternalAccounts`:

```graphql
mutation UpdateBatchInternalAccounts($internalAccounts: [InternalAccountInput]) {
  updateBatchInternalAccounts(internalAccounts: $internalAccounts) {
    internalAccounts { id name identifier parentPlatform status }
    validationResults {
      iaIdentifier
      validationResult { issueType errorMessage }
    }
  }
}
```